**`environment_variable`: a vault credential applied as requests leave**

`environment_variable` credentials sit alongside MCP credentials in the vaults of Claude Managed Agents (beta). A vault holds secrets that Anthropic manages for the developer, and it is attached to a session with `vault_ids`. What sets this credential kind apart is where it takes effect: it is substituted into outbound requests at egress, the point at which a request goes out. The MCP credentials in a vault are a different category, made up of auto-refreshed OAuth credentials and static bearer tokens.